# Reference card: desktop, browser, and office products in Compliance API local sessions

Each session returned by `/v1/compliance/apps/sessions/local`, the Compliance API's local session endpoints for Claude Enterprise organizations, is identified by a `product_surface` value.

| Product | `product_surface` | Coverage |
| --- | --- | --- |
| Cowork in Claude Desktop | `cowork` | Stable |
| Claude Code (terminal, Claude Desktop, or IDE extension) | `claude_code` | Stable |
| Claude Science desktop app | `claude_science` | Beta |
| Claude in Chrome, classic side panel and scheduled shortcuts | `claude_in_chrome` | Beta |
| Excel add-in | `office_agents/excel` | Stable |
| PowerPoint add-in | `office_agents/powerpoint` | Stable |
| Word add-in | `office_agents/word` | Stable |
| Outlook add-in | `office_agents/outlook` | Stable |
| Google Docs add-in | `office_agents/google_docs` | Beta |
| Google Sheets add-in | `office_agents/google_sheets` | Beta |
| Google Slides add-in | `office_agents/google_slides` | Beta |

The first four rows describe products running on the user's machine. The Excel, PowerPoint, Word, and Outlook add-ins make up Claude for Microsoft 365, and their sessions belong to the local family whether the user works in the desktop or the web apps.

**Caution on office values.** A session can carry `office_agents` with no suffix. That value names no app, and it can originate in Claude for Microsoft 365 or in the Google add-ins, so it cannot be assigned to either vendor.

**Caution on Chrome.** Counting `claude_in_chrome` sessions may miss Chrome activity, because a Claude in Chrome conversation can be a local session, a remote session, or a chat.

**Outside this card.** Among sessions from the remote endpoints, Cowork has stable coverage, while Claude Tag and the new projects experience are in beta.